"Version drift" is the fourth and last category in the Zoom plugin's troubleshooting guide for the Zoom Meeting SDK on macOS. The guide, part of a Claude plugin in the anthropics/knowledge-work-plugins GitHub repository, recommends re-running feature-level tests on four modules: breakout, share, annotation and AI companion. Its second recommendation is to compare the API reference map for interfaces that were renamed or are newly required.